Marcus, the sole developer at a veterinary clinic, tried one long prompt that asked an AI to read mail, judge it and decide every follow-up step. His other attempt, pure if-statements, could not tell a worried pet owner from a routine booking. He needs a way to divide the work.

The Claude Agent SDK email-agent demo (anthropics/claude-agent-sdk-demos) states its principle as keeping control flow in code and delegating intelligence to AI. Its listeners are TypeScript files that respond to email events. Complex logic, meaning control flow and email operations, stays in that TypeScript. Nuanced decisions such as categorization, sentiment and extraction go to Claude subagents through `context.callAgent()`.

For Marcus, a subagent would judge urgency and return a structured value, and his code would decide whether to call `context.starEmail()`. In the demo's finance example, the `callAgent()` option is marked "when callAgent is implemented".